# Code review: a server's messages under the MCP Tasks Extension

This review checks a server against SEP-2663, the Final proposal (created 2026-04-27) for the Model Context Protocol (MCP) Tasks Extension, under which tool calls can run as asynchronous tasks. The SEP records the accepted design, and later changes belong to the current specification.

**Cancel reply: change required.** The server answered `tasks/cancel` with this:

```json
{ "jsonrpc": "2.0", "id": 9, "result": {} }
```

`CancelTaskResult` is an empty `Result`, but its `resultType` MUST be `"complete"`:

```json
{ "jsonrpc": "2.0", "id": 9, "result": { "resultType": "complete" } }
```

The handler also acknowledges IDs it has never seen. An unknown `taskId` SHOULD produce a JSON-RPC error.

**Job keeps running after a cancel: acceptable.** Cancellation is cooperative. The server owes the client an acknowledgement and nothing more, and it decides whether and when to stop. A move to `cancelled` is never promised.

**Status push: change required.** Sending `notifications/tasks` alongside poll responses is something servers MAY do, with params typed as `NotificationParams & Task`. This notification is incomplete:

```json
{
  "jsonrpc": "2.0",
  "method": "notifications/tasks",
  "params": {
    "taskId": "786512e2-9e0d-44bd-8f29-789f320fe840",
    "status": "completed"
  }
}
```

Every notification carries a full `DetailedTask`, matching what `tasks/get` would return at that instant. The SEP's example for a completed task also has `createdAt`, `lastUpdatedAt`, `ttlMs`, `pollIntervalMs` and the final `result`.

**Progress events: remove.** The server emits `notifications/progress` on the `subscriptions/listen` stream for the task. That notification and `notifications/message` MUST NOT appear there, and SEP-2663 supports neither for tasks at all.